**Access control in Claude apps gateway**

Claude apps gateway uses the organization's identity provider (IdP) groups as the basis for access control. Groups map to three things: model allowlists, managed settings policies, and upstreams (the model providers the gateway forwards to). Model access is enforced server-side, by the gateway. For settings, the work is split: the gateway selects the managed settings policy for each group, and the Claude Code CLI applies it at the managed settings tier.